**400 when removing a service account from an old workspace**

*Removing a service account from a workspace we archived. Claude API says 400. I thought this delete always gave 200?*

Archived workspaces are the exception. The Delete Service Account Workspace Member endpoint, `DELETE /v1/organizations/workspaces/{workspace_id}/service_accounts/{service_account_id}`, returns 400 when the workspace in the path is archived.

What you're remembering is the endpoint's idempotency: removing a membership that is already gone returns 200 instead of an error. That rule doesn't extend to archived workspaces. If a script loops over many workspaces to remove a service account, have it skip the archived ones or handle the 400 that they return.